A new hire at a phone store wonders why letting shoppers pick their own perks should count as a hard engineering job, when it looks like a few extra choices on a screen. Anthropic's December 17, 2026 article on T-Mobile's use of Claude explained why, using T-Mix, the T-Mobile offering that lets customers personalize wireless plans and choose benefits. Behind every T-Mobile customer interaction are thousands of interconnected systems, from commerce and orders to partner integrations and provisioning. Many were built at different times and for different purposes, so a seemingly simple change can have implications across multiple applications. To build T-Mix, T-Mobile's teams had to rethink three things: how plans and benefits are configured, how orders are processed, and how different systems work together across digital channels and stores.